**Fields of a `content_block_location` citation**

`content_block_location` labels a citation that the Claude API returns for a custom content document, meaning a document supplied as a list of content blocks. Besides `type`, the object has five fields: `cited_text`, `document_index`, `document_title`, `start_block_index` and `end_block_index`.

```json
{
  "type": "content_block_location",
  "cited_text": "The exact text being cited",
  "document_index": 0,
  "document_title": "Document Title",
  "start_block_index": 0,
  "end_block_index": 1
}
```

The passage in `cited_text` is not counted toward output tokens.